After some trial and error in a Slack thread, a site reliability engineer and Claude land on a Datadog query that finally surfaces the right data. She assumes Claude will write it into its instructions by itself, but days later no proposed change has appeared.

Claude Tag won't open pull requests to the skills repository unprompted. That repository is where the organization keeps the instructions that teach Claude tools and processes. When something Claude learned should stick, she asks in the channel:

```text
@Claude that worked. Open a PR to the skills repo so the Datadog skill includes that query pattern.
```

Provided Claude has write access to the repository, it opens the pull request, and a person reviews and merges it.